An engineer at a hotel-booking startup reads `text` from every incremental update that the Claude Messages API streams. His parser throws a missing-key error on some updates, and he has wrapped the line in a try/except that silently discards them.

Those updates are other kinds of delta. The `delta` in a `content_block_delta` event has one of five types, each with its own payload field. `text_delta` uses `text`, `input_json_delta` uses `partial_json` (a string), `citations_delta` uses `citation`, `thinking_delta` uses `thinking`, and `signature_delta` uses `signature`. He replaces the try/except with a Python lookup on the delta's `type`:

```python
PAYLOAD_FIELD = {
    "text_delta": "text",
    "input_json_delta": "partial_json",
    "citations_delta": "citation",
    "thinking_delta": "thinking",
    "signature_delta": "signature",
}
delta = event["delta"]
payload = delta[PAYLOAD_FIELD[delta["type"]]]
```

All five kinds now reach his code, and he keeps `partial_json` typed as a string.